**Q: Is client-side refusal fallback more mature on the Claude API than on Bedrock or Google Cloud? I figured first-party would be out of beta.**

A: The status is the same everywhere: beta. The middleware, which lets a Claude SDK retry a refused request on another model, is in beta on each of these platforms:

- Claude API
- Amazon Bedrock
- Amazon Bedrock (bedrock-runtime)
- Claude Platform on AWS
- Claude Models on Google Cloud (Anthropic managed)
- Claude Models on Google Cloud (Google managed)
- Microsoft Foundry

One client-level exception exists. The PHP clients for Amazon Bedrock (`bedrock-mantle`) and Microsoft Foundry have no beta namespace, which the middleware requires, so there you write the retry yourself.